The head of a hotel chain's guest line worries that an AI assistant will sound stiff to callers who speak in a local style. SK Telecom (SKT) weighed the same concern when it chose Claude for customer service in Korea. Eric Davis, Head of AI Tech Collaboration Group at SKT, said, "Claude is more relatable and creative." According to Anthropic's case study, other AI models generated formal, detached responses, while Claude demonstrated the cultural sensitivity needed for natural conversations across Korean regional dialects. The case study says this warmth proved especially valuable in Korean customer service, where cultural nuance and empathy are essential. Natural communication was the second of SKT's three selection requirements, after brand safety. The comparison with other models is the case study's account of SKT's evaluation.